Kenji teaches an evening programming class and wants to demonstrate how Claude uses a calculator tool. He would like to pause after every reply, discuss it with the students, and only then let the conversation move on, or stop it there.

He uses the Anthropic Ruby SDK's beta tool runner, built with `client.beta.messages.tool_runner`, which executes tools and continues the conversation. For manual, step-by-step control it offers `#next_message`, which gets one message at a time. The pattern is a loop that breaks when the method returns `nil`:

```ruby
loop do
  message = runner.next_message
  break if message.nil?
  puts message.content
  break if gets.strip == "stop"
end
```

Between calls Kenji's own code processes the message and decides whether to continue. Here, pressing Enter fetches the next message and typing `stop` leaves the loop.